The object returned by `client.with_middleware()` in the Anthropic Python SDK is a copy of the client with extra middleware added. It has no HTTP client of its own and shares the one belonging to the original client. For that reason, do not close the copy after using it. `timing_middleware` below is a middleware function you define.

```python
timed_client = client.with_middleware(timing_middleware)
# timed_client shares client's HTTP client: don't close timed_client
```